A child can be heavier than the top row of a label's chart just as easily as lighter than the bottom row. In either direction, and for age as well as weight, Claude Haiku 4.5 is instructed to say that the label doesn't cover the child and to send the person to a doctor or pharmacist. Borrowing a dose from some other chart to fill the gap is not permitted. The instruction belongs to the model's medication dosing block, Anthropic's `<medical_guidance>` text for the Claude API system prompt.